**Q: "Bundle" in Claude Tag: what is it, and what can I edit on one by API?**

A Claude Tag Bundle is a named set of access to your tools. Claude Tag is Claude working in Slack, and the Claude Tag API attaches a Bundle either to a single Slack channel or to a workspace. Beyond attaching it, the API can modify these parts of a Bundle:

- its instructions
- its GitHub repositories
- the plugins it loads
- its service credentials
- the domains it allows or blocks

That makes Bundles the piece to look at when a script needs to give a channel its tools. The Claude Tag API is in beta and open to Claude Enterprise organizations only.